The prior-auth-review-skill in Anthropic's anthropics/healthcare repository includes two instructions on how Claude should run its stages. First, Claude must read the actual subskill markdown file and follow it; the skill's words are "Don't execute from memory." Second, in Subskill 1 (Intake & Assessment), the calls to the NPI, ICD-10 and CMS Coverage MCP connectors are to run in parallel for optimal performance. Those connectors handle provider verification, diagnosis code validation and Medicare coverage policy lookup.